Every change at a weather-risk reporting company ships with a rollback plan, and the developer has penciled in "switch it back off" for the no-retention launch. On Claude Models on Google Cloud (Google managed), that step doesn't exist. The company can't undo zero data retention (ZDR) there, and its Anthropic account team might not be able to either.

The reach is also wider than one project. ZDR can cover every Google Cloud project linked to the company, including projects that the company or Anthropic links after the Platform Zero Data Retention terms are accepted. It might extend to models that the terms don't cover, and a project's own data retention setting in Google Cloud might not stop it. The developer should arrange with the account team, ahead of time, which projects stay without ZDR.